**Is there a way to see which service accounts belong to one of my Claude API workspaces?**

Yes. The Claude API has an endpoint named List Service Account Workspace Members, which belongs to the beta organization part of the API. Send a `GET` request to `/v1/organizations/workspaces/{workspace_id}/service_accounts`, and it lists the service accounts that are members of that workspace, each with its `workspace_role`.

Before relying on it, know that it needs an OAuth access token with the `org:admin` scope, because Admin API keys are not accepted. The list also leaves out the implicit default-workspace membership and any memberships of archived service accounts, and an archived workspace returns a 400.